**A cleanup job that gets 429 while removing projects and files**

Consider a script that removes many projects or files in the new projects experience through the Claude Compliance API and starts receiving 429 although its parent organization is well below 600 requests per minute. The shared limit is not the only thing such calls can use up. Project and file deletes in that experience can run out a different allowance, held at the parent organization level: the separate delete budget.